The prompt injection classifiers for Claude's computer use tool scan tool output, such as screenshots, for commands embedded in content. They don't suit every use case; a deployment without a human in the loop is one example. You can opt out and have them turned off by contacting support at https://support.claude.com/en/. While the classifiers are on, precautions such as a minimally privileged virtual machine or container and a domain allowlist still matter.